**My team already calls Claude through Agent Platform, so I figured the Anthropic-operated option on Google Cloud would work if I just swapped the URL. Did I skip something?**

Yes, the account setup. Onboarding for Claude Models on Google Cloud (Anthropic managed), the offering where Anthropic operates the Claude API, has two stages: set up your account, then make your first request. This offering uses a new Anthropic organization for your project, which the Google managed offering doesn't have, and access is granted separately through its own IAM roles.

In the Google Cloud console, look for the option labeled **Anthropic managed**. After setup, requests go to `claude.googleapis.com`, with your workspace ID in the URL. Both stages are described at https://platform.claude.com/docs/en/build-with-claude/claude-models-on-google-cloud/anthropic-managed.